An error response from a Zoom Team Chat backend probe is not always a bad sign. By the standards of the partner-built Zoom plugin's preflight runbook, an actionable 4xx in JSON is as acceptable as a 200 from `/team-chat/api/bot/token`, whereas an HTML 404 page should never appear there. Validation errors or data are fine from `/team-chat/api/channel/list`, but a generic 404 is not. For `/team-chat/api/config`, success means the required flags appear as configured.